**How to lay out and maintain an always-on agent's memory**

An always-on agent works across many disjointed runs, or periods of work, and memory carries what it can't look up again. These steps are based on Anthropic's guide "Building always-on agents".

**1. Arrange memory as a directory of files.** The guide offers one example setup:

```
instructions.md
index.md
reported.md
notes/
progress/
```

The three files `instructions.md`, `index.md` and `reported.md` are loaded at the start of every run. The `notes/` and `progress/` folders are read only when needed. The directory should map to durable storage, usually a database or an object store, so that memories outlive the worker process that starts runs.

**2. Let the agent write during the run.** In the example setup, the agent writes to memory while it works.

**3. Plan for sessions that grow too long.** A session is the transcript of messages and tool calls that runs work inside. Once it becomes too long, either compact the older messages or start a new session. Detail is lost either way, so anything that must persist should be saved to memory along the way.

**4. Consider adding dreaming.** Memory saved during a run is not the only option. Dreaming is an addition that reviews past sessions in order to curate memories. It can replace entries that have become outdated, and it can find patterns that only show up across many runs. Anthropic's post on agent memory covers dreaming in more detail.